Every morning, a property manager's agent has to open a maintenance ticketing program that greets it with a sign-in screen. The developer needs a way to hand over an account name and password.

With the computer use tool on the Claude API, where Claude controls a desktop by screenshot, mouse, and keyboard, the username and password go in the prompt inside XML tags such as `<robot_credentials>`:

```text
<robot_credentials>
username: maintenance-bot
password: example-password
</robot_credentials>
```

The layout inside the tags here is only an illustration.

This setup has a cost. Using computer use within applications that require login increases the risk of bad outcomes as a result of prompt injection. Anthropic advises reviewing its guidance on mitigating jailbreaks and prompt injections before giving the model any login credentials.